**We've sent clients links to pages we made in Claude Design. Will they break when claude.ai/design shuts down?**

That depends on the kind of link. A page you published from standalone Claude Design with "Publish as artifact" is an artifact in Claude, so the standalone version's closing on December 14, 2026 doesn't affect its link. Temporary public links are a different matter: they expire on their own in about an hour, so any you sent a while ago have already stopped working, regardless of the shutdown.